Sofia, a QA lead, is wary of handing a bug to a remote agent. She pictures a black box that edits files without checking them and offers no way to step in when it heads the wrong way.

A Claude Code cloud session, which runs Claude Code on cloud infrastructure with her GitHub repository, includes both checking and a way in. Once the environment is ready, Claude reads the code, makes changes, writes tests and runs commands to verify the work. Meanwhile Sofia can monitor progress through the web interface and provide guidance there if needed. If she sees Claude editing the discount module when the fault lies in tax rounding, she can say so in the web interface while the task is under way. If all looks fine, she doesn't have to intervene.